**Q: What do people tend to get wrong when choosing between Claude chat and Claude Cowork?**

A: There are two opposite errors, according to Austin Lau, growth marketing lead at Anthropic. The most common one is reaching for chat for everything, so you never feel the difference Claude Cowork can make. The reverse is giving Claude Cowork one-off questions and then waiting around for something chat would have answered in five seconds. Lau's rule of thumb, from his June 3, 2026 article, addresses both: keep questions, explanations and brainstorms that fit in a few exchanges in chat, and send Claude Cowork the tasks that end in a deliverable, such as a deck or a spreadsheet.